**Troubleshooting JSON replies from the Claude API**

These entries cover apps that need JSON from Claude, with or without structured outputs, the feature that sends a JSON schema in the request's `output_config` parameter. The `stop_reason` value in each response reports why Claude stopped.

**Field names change between replies.**
*Cause:* The JSON was requested only in the prompt. Asked that way, Claude Opus 5 might label the same field `name` once and `title` another time.
*Fix:* Write the fields into a JSON schema, include the schema in the request, and verify that the reply finished before reading it.

**The schema has no `additionalProperties` setting.**
*Cause:* The setting was left out, although the API requires it in a structured outputs schema.
*Fix:* Set `additionalProperties` to false. In a Python dictionary the line is `"additionalProperties": False`. It also keeps Claude from adding fields beyond those the schema lists.

**The JSON ends in the middle of a string.**
*Cause:* If `stop_reason` is `max_tokens`, Claude used up the `max_tokens` limit in the request. That limit covers both how much Claude thinks and how much it writes.
*Fix:* Repeat the request with a larger `max_tokens`, for example 16000 after 4000, and check `stop_reason` on the new response too.

**A schema was sent, but the reply doesn't match it.**
*Cause:* On models later than Claude 5.5, a reply might not follow the schema. The response signals this with a `stop_reason` of `schema_enforcement_failed`.
*Fix:* Try the request one more time, or hand it to a person.